**Q: I tried to start a Claude Code cloud session from my local repo and got a long error ending in "The GitHub App preflight failed transiently." What actually broke?**

Two things failed together. Claude Code couldn't build or upload the bundle of your local repository. Also, its earlier check of whether the cloud service can clone the repository from GitHub (the "preflight") gave no definite answer. That check ended in an error a retry could clear, such as a network error, a timeout, or a temporary server error.

The message opens with the bundle problem and closes with the preflight sentence:

```text
Could not upload repo bundle (<error>). The GitHub App preflight failed transiently (network or service hiccup) — retry in a moment to start from GitHub instead
```